**How does a math-proof siege run verify a proof, and what happens if early attempts fall short?**

In a `/math-proof:siege` run, part of Anthropic's math-proof plugin for Claude Code, a judge sub-agent sets a goal and worker sub-agents answer its questions round by round. Once a worker's answer contains a complete proof of that goal, or a complete disproof, two more workers go through that exact text line by line before the judge concludes. If the opening rounds don't get that far, later rounds send more workers per round, and most of them are pointed at the one step the proof still lacks. The final `proof.md` includes a Status section that states plainly what is proved and what is not.